# Lesson: owners and file modes on an added MCP tunnel host

Three file modes and one numeric owner cover the protected paths on a Docker Compose host that joins an existing Claude Enterprise MCP tunnel. Such a machine is called an added host, and it takes most of its files from the first host, the one set up first.

| Path | Owner | Mode |
|---|---|---|
| `data` | `65532` | `0700` |
| `data/tls.crt`, `data/tls.key` | `65532` | `0600` |
| `data/connect-token` | `65532` | `0400` |

**The directory.** After `mkdir -p mcp-tunnel/config && cd mcp-tunnel`, run `sudo install -d -m 0700 -o 65532 -g 65532 data`. A host that already runs a tunnel stack from a directory named `mcp-tunnel` needs another install name, since reusing it replaces that stack's containers and can overwrite its files.

**The TLS pair.** Both files come from the first host, together with `docker-compose.yaml` and `config/`. Set the owner and mode, then delete any transfer copy.

**The token.** An Owner (Owner or Primary Owner) supplies a connect token named for this host. Store it from the deployment directory:

```bash
(
  sudo -v && printf 'Connect token: ' && read -rs TOKEN; echo
  [ -n "$TOKEN" ] && printf %s "$TOKEN" |
    sudo install -m 0400 -o 65532 -g 65532 /dev/stdin data/connect-token &&
    sudo ls -l data/connect-token
)
```

Expect a listing with the current time and a size above zero.

**Later replacements.** After each renewal or new certificate authority (CA), the TLS pair is copied and protected again, on one added host at a time. Correct permissions don't finish the job. A running proxy doesn't see a file that `mv` or `install` replaced, so create both containers again.